Sofia leads a small team building a finance assistant on Claude. She has one week to set up quality testing and two options: have an analyst carefully hand-score a couple dozen questions, or write several hundred questions that a program scores. The collection she is building is an eval set, a group of test cases used to measure output quality. A reference answer in the evaluation set of the Claude Cookbook guide "Retrieval augmented generation" (July 2, 2024) favors the second option: a larger number of test cases with automated grading is better than fewer cases with high-quality human grading. The guide's own end-to-end evaluation is automated too. It used Claude 3.5 Sonnet as judge to grade 100 questions against reference answers, a pattern Sofia can copy.